A high school economics teacher watches a colleague download a real Excel workbook from a chat with Claude. He is puzzled, since he thought of chat assistants as producing words only, and he asks how a conversation can end in a working file.

The explanation is what Anthropic called "Claude's computer" in its September 9, 2025 announcement of the file creation feature. Anthropic gave Claude access to a private computer environment where it can write code and run programs. Claude uses that environment to produce the files and analyses a user needs. So the workbook his colleague downloaded did not come from pasting chat text into a file by hand. Claude could write and run code behind the scenes to build it, while the colleague only described the result she wanted.